Kwame runs IT support for a regional chain of bike shops. He keeps a spreadsheet of who should have access to Claude, and he updates it by hand whenever a store manager emails him about a new hire. The sheet is usually a week out of date, and he wants a proper way to get people their accounts.

The feature he is looking for is provisioning, the term for supplying users with accounts. For a team using Claude, provisioning can be set up in either of two ways, named JIT and SCIM. One Claude Help Center article handles both: "Set up JIT or SCIM provisioning". Kwame opens the collection "Identity management (SSO, JIT, SCIM)" to reach it. Before enabling anything, he also reads the neighbouring article "Important considerations before enabling single sign-on (SSO) and JIT/SCIM provisioning", which is intended for review ahead of turning provisioning on.